**Our router sends traffic across several Claude model families. Which model IDs should go on the allowlist for server-side refusal retries?**

Server-side fallback, the Messages API beta (`server-side-fallback-2026-07-01`) that reruns a refused request on another model, lists ten supported models in four families:

| Family | Model IDs |
|---|---|
| Fable | `claude-fable-5-2`, `claude-fable-5-1`, `claude-fable-5` |
| Mythos | `claude-mythos-5-2`, `claude-mythos-5-1` |
| Opus | `claude-opus-5-6`, `claude-opus-5-5`, `claude-opus-5` |
| Sonnet | `claude-sonnet-5-6`, `claude-sonnet-5-5` |

The beta runs on the Claude API and on Claude Models on Google Cloud (Anthropic managed). For a model that isn't in the table, use client-side fallback, in which the SDK does the retrying. Models you name in `fallbacks` must be permitted fallback models of the requested model.